Headline numbers go first, trends and breakdowns second, and drill-down detail last in this dashboard arrangement. In practice that means 2-4 KPI (key performance indicator) cards across the top, 1-3 charts below them with the biggest space reserved for the primary one, and, if wanted, a sortable, scrollable table underneath. Complexity decides whether filters live in the header or in a sidebar. This is the standard layout, adjusted to fit the content, of `/build-dashboard` in Anthropic's Data Analyst plugin.